**Ending Claude Code's access to a client's account**

At the end of a contract, a freelance web developer named Oskar wants Claude Code to stop being logged in to his client's project tracker. Closing the terminal doesn't feel like enough.

The tracker is connected as an MCP (Model Context Protocol) server with an OAuth login, and Claude Code has a sign-out option for it. Oskar runs `/mcp`, selects the server, then selects **Clear authentication**. Claude Code deletes the tokens it stored for that server. It also asks the authorization server, the service that issued the tokens, to revoke them, but only if that authorization server supports revocation.

One step happens outside Claude Code. If the service Oskar signed in to lists the apps connected to his account, he should remove Claude Code from that list too.